**The case that never passes**

The system prompt of a Claude-powered chemistry homework helper has grown four new paragraphs, all aimed at one unit-conversion case that the eval marks wrong every round. The score on that case has not moved.

When a case fails in every round, the grader, the component that marks answers right or wrong, is the first suspect. It should be audited before more prompt content is written for that case. The developer reads Claude's actual answer next to the grader's verdict and checks whether the verdict is justified.

Grader faults can distort headline results too. In one measured case, re-grading shrank a claimed +9-point win to +3. That figure shows the possible size of the effect, and the developer's own eval needs its own audit and re-measurement.